**The PR review example command: frontmatter and inline context**

The PR review command in `advanced-workflows.md` (command-development skill, Anthropic's plugin-dev plugin) is the example of a sequential workflow command for Claude Code. Its frontmatter sets `argument-hint: [pr-number]` and `allowed-tools: Bash(gh:*), Read, Grep`. The positional argument `$1` stands for the PR number, and lines using the exclamation-mark-and-backtick syntax execute Bash to pull in context.

```markdown
---
description: Complete PR review workflow
argument-hint: [pr-number]
allowed-tools: Bash(gh:*), Read, Grep
---

# PR Review Workflow for #$1

## Step 1: Fetch PR Details
!`gh pr view $1 --json title,body,author,files`
```

Later steps run `gh pr diff $1 --name-only` and `gh pr checks $1` the same way.